**Sealy Heart and Vascular Institute: the cardiologists' workflow**

The Sealy Heart and Vascular Institute at the University of Texas Medical Branch (UTMB) uses Qualified Health's Claude-powered platform. Cardiologists log in and see a census, or list, of patients who have been pre-screened by AI and have opportunities for more optimized management in areas like heart failure and valvular disease. The system then brings forward relevant medical and historical context, balanced with evidence-based appropriateness criteria, according to Anthropic's case study.